**Questions and answers: Claude Code limits on the Max and Ultra plans**

*How do the limits on individual Max and Ultra plans compare?*
Max has a five-hour session limit and a weekly limit, as Pro does. Ultra has a weekly limit, and verified Ultra accounts have no five-hour session limit. Both Max and Ultra carry an additional weekly limit for Fable, separate from the general one.

*Does an Ultra account get the wrap-up allowance?*
The wrap-up allowance is a small, capped amount of usage, still rolling out gradually, that lets Claude Code finish a step in progress at the five-hour limit. It doesn't apply to verified Ultra accounts, which have no such limit. An Ultra account with a temporary limit gets it as Max does until that limit is removed: at each five-hour limit, within the weekly limit.

*What can a Max subscriber do at a limit?*
Someone who hits limits consistently can consider upgrading to Ultra. Enabling usage credits keeps Claude available after the five-hour, general weekly, or Fable weekly limit. The other choices are switching to a Claude Console account to purchase API usage credits for intensive coding sprints, or waiting for the reset.

*What can an Ultra subscriber do?*
Usage credits let an Ultra subscriber continue past the general weekly limit or the Fable weekly limit. Buying API usage credits through a Console account for a coding sprint and waiting for the reset are also available.

*Will API credits be purchased automatically?*
That happens only if you have chosen to use API credits and auto-reload is enabled, in which case credits are added when your balance runs low. Auto-reload is optional and is managed in the Console Billing settings, not in Claude Code.